`calculator_tool` is the example tool schema in the Claude Cookbook "Tool evaluation" notebook (September 10, 2025), written as a Python dictionary. A tool schema tells Claude the tool's name, description and accepted input. This one names the tool `calculator` and defines an object-typed `input_schema` with a single string property, `expression`, which is listed as required.

```python
calculator_tool = {
    "name": "calculator",
    "description": "",
    "input_schema": {
        "type": "object",
        "properties": {
            "expression": {
                "type": "string",
                "description": "",
            }
        },
        "required": ["expression"],
    },
}
```